**Having the intake waiting when a headcount is approved**

When a new req is approved, the intake should be ready for the hiring manager. Claude Cowork can look in the Hiring folder on weekdays at 9am, run `/recruiting-pipeline` (the hiring-manager intake skill) in every new subfolder, and write the intake transcript and finished role spec to that role's folder. This kind of recurring run is a scheduled task, set up from Scheduled in the Cowork sidebar or with the `/schedule` command in the prompt.